A warehouse inventory system runs an agent at 3 a.m. to clean up old scripts. Some nights a step stops to ask permission, and a developer proposes a shortcut: approve everything automatically so the job finishes before the morning shift.

That shortcut is the wrong answer for Claude Managed Agents (beta). The pauses come from the `auto` permission policy, available in the Go SDK from version 1.72.0, which lets a tool call wait for approval. The application's event loop, which reads the session's event stream, replies with either `allow` or `deny`.

For a run that no one is watching, such as this overnight job, the loop should answer `deny`. Code should never respond `allow` to every paused call. The warehouse team therefore has its unattended Go worker deny each pause instead of approving them wholesale.